The `sequence-load` skill of the Apollo plugin for Claude Code and Cowork has Claude show a summary once contacts are enrolled in an Apollo.io outreach sequence. Under the heading "Sequence loaded successfully", it reports four fields, followed by a "Contacts enrolled:" table:

```
| Field | Value |
|---|---|
| Sequence | [Name] |
| Contacts added | [count] |
| Sending from | [email address] |
| Credits used | [count] |

| Name | Title | Company | Email |
|---|---|---|---|
```